**A scope I need isn't advertised by the MCP server**

*We use dynamic client registration with Tunnel OAuth configuration on a Claude Enterprise MCP tunnel. I want `docs:write`, but our MCP server's 401 names only `docs:read`. Can I request it regardless?*

Not with dynamic client registration. Claude takes the scopes it registers from the MCP server: first from the `401` response, and only when that response names none, from `scopes_supported` in the server's protected-resource document (`/.well-known/oauth-protected-resource`). Every entry in **Requested scopes** has to fall within that registered set.

Your `401` names `docs:read`, so the `scopes_supported` fallback doesn't come into play, and `docs:write` lies outside the set. When a scope you need isn't among the registered ones, use your own OAuth client instead, and leave **Registration endpoint (optional)** blank.